**There's a field in Salesforce that my login isn't allowed to edit. I figured the connector has its own permissions, so I could have crm-autopilot change it for me. Would that work?**

It wouldn't. The `crm-autopilot` skill in Anthropic's small-business plugin writes to Salesforce through `dispatch`, a tool of the Headless 360 connector, and `dispatch` runs as the signed-in owner with that user's access. The skill therefore cannot bypass your permissions: a field you cannot edit in Salesforce cannot be edited through the skill either.

If a write fails for this reason, the skill tells Claude to report the error as a limit on your own access and not as a plugin failure.